Anthropic's 2025 Economic Index found that 44% of Claude's API traffic, nearly half, mapped to computer and mathematical tasks. The 2026 State of AI Agents Report says its survey reflects the same pattern. Nearly all organizations surveyed were adopting coding agents, followed by similarly quantitative tasks that included supply chain optimization and financial planning.